The Java SDK tool runner for the Claude API is a beta helper that executes tools when Claude requests them. It catches every exception that escapes a tool's function and automatically turns it into a tool result with `is_error: true`. Intercepting that error before delivery to Claude is not currently supported in Java. An application that needs specific error content catches the exception within the function and returns content of its own.